**I do commercial contracts for several clients at once. Does Claude's Commercial Legal plugin have a way to organize work by matter and move between them?**

It does, through matter-workspace. That component of the Commercial Legal plugin manages matter workspaces and has five actions: new, list, switch, close and detach, the last of which the plugin's listing marks as "practice-level." It is meant for multi-client practitioners like you. The situations it covers include creating a matter, switching the active matter, listing matters and archiving a matter. When you finish with one client's work and turn to another's, switch is the action that changes which matter is active.